# FAQ for Owners rolling out Claude Code server-managed settings

Server-managed settings are configuration that Owners on Claude for Teams or Claude for Enterprise deliver to Claude Code from the claude.ai console. The security approval dialog asks a user to accept sensitive items such as hooks.

**Our developers sign in with `/login` and never saw a dialog. Is that expected?**
It can be. Claude Code v2.1.315 or later applies the settings in an interactive session without asking if it fetches them from `api.anthropic.com` with a Team or Enterprise claude.ai login saved by `/login` or `claude auth login`, and `forceLoginOrgUUID` in the machine's MDM policy or managed settings file is unset or includes the login's organization. Version 2.1.337 and later add a check for machines lacking `forceLoginOrgUUID`: `allowedAdminConsoleOrgUUIDs` has to be unset or include the organization. All applicable conditions must hold.

**A developer reported `Your organization may apply global configuration to Claude Code`. Must they act?**
No. It is a notice shown to Team and Enterprise users, and work can continue.

**Two colleagues share a configuration directory and are prompted in turn. Why?**
For saved claude.ai logins and the keyless Console sign-in, there is one approval per organization, belonging to whichever account approved last. In sessions where Claude Code does ask, the dialog returns when another account signs in to that organization, or when the settings requiring approval change.

**Will shipping instructions through `claudeMd` prompt anyone?**
Not on v2.1.260 or later; before that version, it required approval. The key carries a managed CLAUDE.md, which Claude reads as instructions and Claude Code doesn't execute. Permission checks still govern the tools Claude uses to follow it.